**Anything in Remote MCP for career goals, feedback or employee documents?**

Three tools cover those topics in Remote MCP, the connector that Remote, a global employment company, lists in the Claude marketplace. Career development has two of them, `list_employee_career_goals` and `list_career_feedback`. Documents have one, `list_employee_documents`. All three names begin with `list_`, and they are the last three entries in the listing's tool list. The feedback tool's name omits the word "employee," unlike the goals and documents tools.